Owen publishes a hobby site about vintage radios and uses Claude to draft articles. Three questions have piled up in his notebook: whether Anthropic's automated visitors read his pages and how to keep them out, whether text that Claude wrote for him may feed a small model he is tinkering with, and what Anthropic does when a government asks about a user.

Each question has its own article in the "Privacy and legal" collection of the Claude Help Center (support.claude.com). "Does Anthropic crawl data from the web, and how can site owners block the crawler?" addresses the first. "Can I use my Outputs to train an AI model?" addresses the second, and Owen should read it before he trains anything. The third is covered by "What is Anthropic’s policy for handling governmental requests for user information?".